**Closing a browser tab**

Shutting a tab through the browser toolset in the beta Messages API of the Claude platform requires one piece of information, a string that identifies which tab to close. That string goes in a field called `tab_id`.

```
tab_id: string
```

No other field is part of the input. The object holding it is `BetaBrowserCloseTabInput`, and the tool that receives it is named `close_tab`.